# Server-side fallback: where the retry happens and what comes back

A safety classifier can refuse a request sent to a Claude model. Server-side fallback, a beta feature of the Claude API and of Claude Models on Google Cloud (Anthropic managed), moves the recovery from that refusal onto the API. When the request carries the `fallbacks` field and a classifier refuses it, the API itself runs the request again on a different model.

The field takes either `"default"`, which lets the refusal's category select the model, or a list of one to three named models. These are the relevant fields of a request to `claude-opus-5-5`, sent with the `server-side-fallback-2026-07-01` beta:

```json
{
  "model": "claude-opus-5-5",
  "fallbacks": "default"
}
```

Each run of the request on a model is called an attempt. However many attempts take place, the caller sends one request and receives one response. That response isn't guaranteed to be an answer. With `"default"`, routing goes one level deep, so a refusal from the selected model becomes the response. A refusal in a category that is excluded from server-side fallback is also returned, and no further models are tried.

Cost follows the attempts. Anthropic describes the billing of server-side fallback attempt by attempt, and the response reports that billing, so the single response is the place to look when accounting for a request that moved between models. Two related rules also work at the attempt level: every attempt uses the request's `service_tier`, and prompt caches belong to one model, so the fallback model doesn't read the first model's cache.

The scope is the one request. Model calls made by your tools aren't covered by its `fallbacks` field.